**Q: Is Anthropic's prompt engineering tutorial on GitHub still being updated?**

No. Anthropic's Prompt Engineering Interactive Tutorial, in the GitHub repository anthropics/prompt-eng-interactive-tutorial, is no longer maintained. A warning at the top of its README gives the reason: the tutorial was written for models that have been retired. The same notice says the repository will be archived on or after December 21, 2026, so that date is the earliest point for archiving rather than a guaranteed day. Readers who arrive at the repository are pointed instead to "Prompting best practices" and to Claude Academy at academy.claude.com.